**How do I make sure a role can't run any model calls at all on Claude Platform on AWS?**

Deny two actions. `CreateInference` authorizes `POST /v1/messages`, and `CreateBatchInference` authorizes `POST /v1/messages/batches`. They are separate IAM actions, so denying one leaves the other unblocked: a role denied only the first could still submit batches if another policy allows it.

```json
{
  "Version": "2012-10-17",
  "Statement": [
    {
      "Effect": "Deny",
      "Action": [
        "aws-external-anthropic:CreateInference",
        "aws-external-anthropic:CreateBatchInference"
      ],
      "Resource": "*"
    }
  ]
}
```

A Deny-only policy like this grants no permissions by itself. Whatever the role should still be able to do has to come from an Allow policy attached alongside it.